**Comparing how four PR Review Toolkit agents grade their findings**

The review agents in the PR Review Toolkit plugin, from Anthropic's claude-plugins-official repository, do not share one scoring system. A number from one agent has to be read on that agent's own scale.

| Agent | What is graded | Scale | Critical level |
|---|---|---|---|
| pr-test-analyzer | Test gaps | 1-10 | 10 (critical, must add) |
| code-reviewer | Issues | 0-100 | 91-100 |
| type-design-analyzer | Four dimensions of type design | 1-10 | |
| silent-failure-hunter | Error handling issues | Flags severity | |

For pr-test-analyzer, the rating belongs to a gap in the tests, and a 10 marks a gap so critical that the test must be added. The code-reviewer agent works on a wider range, 0 to 100, and reserves the label critical for issues that score between 91 and 100.

The type-design-analyzer agent also uses 1-10, but it applies the scale to four dimensions of type design quality and invariants: type encapsulation, invariant expression, type usefulness and invariant enforcement. It is intended for the moments when new types are introduced, when a pull request with data models is being created, and when type designs are refactored.

The silent-failure-hunter agent flags how severe each error handling issue is. It searches for silent failures in catch blocks, error handling that is inadequate, inappropriate fallback behavior and missing error logging. Use it after implementing error handling, when reviewing try/catch blocks, and before finalizing pull requests that contain error handling.